**Q: A sharing option for live artifacts vanished from Cowork after I updated Claude Desktop. Is this a bug? And what about the artifacts I already shared?**

It may well be intended behavior. Claude Desktop v1.44121.1 (2026-09-02) changed live artifact sharing in Cowork to follow your organization's Artifacts setting and its sharing policies. From that release, members no longer saw sharing options that their organization had turned off, so a missing option can reflect your organization's choice.

Artifacts that were already shared kept two actions: Copy link and Unshare. You can still copy the link to such an artifact or stop sharing it.